**How many "When to invoke" scenarios**

The "When to invoke" list in a Claude Code agent body has a minimum, a recommended range and a maximum in the triggering guide of the plugin-dev plugin's agent-development skill. The minimum is 2, usually one explicit and one proactive scenario. The recommendation is 3-4, covering explicit, proactive, and one implicit or edge case. The maximum is 5, since going beyond that "bloats the body without adding routing signal."